The org-planning skill in Anthropic's human-resources plugin includes a table of "Healthy Org Benchmarks", and its first metric is span of control, measured as the number of direct reports a manager has. The skill gives 5-8 direct reports as the healthy range. It treats two cases as warning signs: fewer than 3 direct reports, or more than 12. The plugin is published in the anthropics/knowledge-work-plugins repository.